Hannah, an engineering director, wants a per-model spending estimate for Claude Code across her teams. Her warehouse team prefers integer columns for sums.

Claude Code's OpenTelemetry export logs a `claude_code.api_request` event (`event.name` is `"api_request"`) for API responses. Each one names the `model`, gives the request's `duration_ms`, and states the estimated cost twice: `cost_usd` in US dollars and `cost_usd_micros` as an integer counted in millionths of a US dollar. The integer version suits Hannah's tables; dividing a total by 1,000,000 gives dollars. Both figures are estimates.

For tracing a single call, the event includes `request_id`, the API request ID such as `"req_011..."`, and, when present, `client_request_id`, a UUID that the client generates and sends as the `x-client-request-id` request header.